**`openssl x509 -ext subjectAltName` on MCP tunnel hosts**

This command prints the names in a host's server certificate on a Docker Compose install of a Claude Enterprise MCP tunnel. Run it in the deployment directory:

```bash
sudo openssl x509 -in data/tls.crt -noout -ext subjectAltName
```

It belongs to the first step of deploying a corrected domain or ID with your own server certificate. Check the certificate against the correct domain, run the command on each host as well, and compare the printed names with that domain. Any failed check means that you renew the server certificate for the correct domain.